The `message` object inside a `message_start` event holds the message `id` in the Claude API's raw Server-Sent Events (SSE) stream, which is what clients using HTTP without an SDK receive. The id has the form `msg_...`. In the example below, `...` stands for content that is left out:

```
event: message_start
data: {"type":"message_start","message":{"id":"msg_...","type":"message",...}}
```

After parsing the `data:` line as JSON, the value is at `message.id`, one level below the event's own `type` field.